**How to build a cascading ticket classifier with Claude**

A cascading, or hierarchical, classifier routes a support ticket in stages. A broad classifier picks a parent category, and a narrower classifier under that parent refines the result into a specific intent, the label for what the customer wants. With the Claude API, the work has two steps.

**Step 1: Arrange your intents as a taxonomic tree.** Group specific intents beneath broader parents. One sample tree looks like this:

* Technical Issues: Software Installation, Hardware Troubleshooting, Network Connectivity and others
* Billing Questions: Invoice Clarification, Payment Processing, Refund Requests
* General Inquiries: Product Information, Order Status, Partnership Opportunities and others

**Step 2: Create classifiers at every level of the tree.** The top-level classifier chooses among "Technical Issues," "Billing Questions" and "General Inquiries." Each of those three categories then gets a sub-classifier of its own. A ticket asking for money back would be sent to Billing Questions first, and the billing sub-classifier would then choose Refund Requests from its three options.

The benefit of this structure is greater nuance and accuracy. Because you can write a separate prompt for each parent path, the billing prompt can concentrate on telling invoices, payments and refunds apart, while the technical prompt deals with software, hardware and networking. Classification becomes more targeted and more specific to its context.

Plan for the drawback as well. Running multiple classifiers can increase latency, and for that reason Anthropic recommends implementing the approach with its fastest model, Haiku. In an API request, a Haiku model is selected with an ID such as `claude-haiku-5-5`.